**`gcpAuthRefresh`: automatic GCP credential refresh in Claude Code**

`gcpAuthRefresh` is a Claude Code setting for Google Cloud's Agent Platform (formerly Vertex AI) that holds a command for obtaining new GCP credentials. When Claude Code detects that the credentials are expired or can't be loaded, it runs the command and then retries the request. Add it to a settings file such as `~/.claude/settings.json`:

```json
{
  "gcpAuthRefresh": "gcloud auth application-default login",
  "env": {
    "ANTHROPIC_VERTEX_PROJECT_ID": "your-project-id"
  }
}
```

In project settings such as `.claude/settings.json`, the command runs under the same workspace trust rule as hooks in settings files, which includes `-p` sessions in folders you've never trusted.